**Run directly on this Mac** is a Claude Science setting for Apple silicon Macs. It runs code on the Mac itself, in a sandbox, instead of in the default virtual machine. Code can then use your installed software, but your files are less protected than in the virtual machine. In this mode, code can read folders you add but can't change them. The setting needs Claude desktop app version 19.9903 or later; Team and Enterprise plans need 19.28495 or later and an Owner's permission.